**Directional scores**

"Directional" is the label that per-round scores carry in a hill-climbing report when the eval has no held-out set. It applies when a Claude-powered app is improved over repeated rounds and the whole case set is scored unsplit, as with a small set or a ranking metric. An improvement that holds across reps (repeated runs of each prompt) is real signal. The headline score in this setup is still a number to iterate on, and it is not suitable for publishing.